**I've used Claude Code for ages, but my team's code lives on GitHub Enterprise Server, and sessions there die on start with `Unable to get organization UUID`. What do I run to fix it?**

Sign in again from Claude Code with this command:

```text
/login
```

Choose an account that is part of your Team or Enterprise organization. The account matters because GitHub Enterprise Server (GHES), GitHub's self-hosted product, is supported in Claude Code only on Team and Enterprise plans. The error appears when Claude Code fails to read a claude.ai organization from the credentials you're currently using, so signing in with an account from that organization is the remedy.